**Q: What happens before step 1 in the TRES Finance plugin's onboarding flow?**

The tres-onboarding skill gives Claude three tasks before the pipeline begins. First, it confirms that the user wants a full onboarding. If the request is ambiguous, Claude is told to ask: "Are you looking to run the full onboarding flow for a new entity, or do you just need help with a specific step (like uploading wallets or validating balances)?" Second, it collects context about the entity being onboarded. Third, it presents the 8-step roadmap as plain text in the chat, so the user knows what to expect before wallet upload starts.